Ines works on a Mac and likes a separate working folder for each branch of a repository. She asks Claude Code, with its sandbox on, to create one for a hotfix, and the command fails with a read-only error. A commit in a sibling folder inside the same project fails the same way.

Those folders are git worktrees, and the sandbox is the restricted environment in which Claude Code runs commands. Claude Code 2.1.323 (November 12, 2026) changed the sandbox on macOS and Linux so that these commands fail read-only:

```bash
git worktree add
git worktree move
git worktree remove
```

Commits also fail read-only in a worktree that the session wasn't started in or given, even one inside the project. Ines creates the hotfix worktree from her own terminal, then starts a Claude Code session in it so that sandboxed commits there aren't caught by this rule.